The MCP roadmap names four routes for taking part in the Model Context Protocol project. The first is to join a Working Group or an Interest Group. The second is to propose a Specification Enhancement Proposal (SEP) or comment on one. The third is to start an experimental extension, which SEP-2133 allows such groups to do in an `experimental-ext-` repository. The fourth is to contribute directly to the specification, SDKs, or tooling, as the contributing guide describes.